`!$accumulator->isComplete()` is the guard condition that keeps PHP code from using a partial Claude API result. A stream from the Anthropic PHP SDK can end before the message is finished. The check belongs after all events have been passed to the `MessageAccumulator`, the class that assembles them into a message, and before `message()` is called.

```php
if (!$accumulator->isComplete()) {
    throw new RuntimeException('The stream ended early');
}

$message = $accumulator->message();
```